**Q: I'm designing the credential store for an MCP client that saves its OAuth client IDs between sessions. What should the lookup key be?**

Key the credentials by the authorization server's `issuer` identifier. The Model Context Protocol (MCP) specification, revision `2026-07-28`, calls this authorization server binding: the client MUST associate credentials with the specific authorization server that issued them.

The rule covers two kinds of client: those that use pre-registered credentials, and those that persist client credentials obtained via Dynamic Client Registration (deprecated as of protocol version `2026-07-28`). If the authorization server later changes, such a client MUST NOT reuse credentials from a different authorization server. Client IDs based on Client ID Metadata Documents, which are self-hosted HTTPS URLs, are portable across authorization servers instead.